# Worked example: drafting the ask for a first sales hire in Spain

Suppose a US company with no Spanish entity plans to hire a sales representative in Spain. A planning note could stop at "loop in tax and HR." Step 3 of the international-expansion skill, part of the employment-legal plugin in Anthropic's claude-for-legal repository, rules out that shortcut. For every function that must be involved, Claude is told to state what the function needs to do and to write the specific questions legal should put to it. The instruction is "Draft the ask."

**What tax counsel needs to do.** Before the first hire, tax counsel analyzes permanent establishment (PE) risk, meaning the risk of a taxable presence in the country. It also determines whether tax purposes require an entity and advises on the local tax treatment of equity.

**Questions for tax counsel, filled in for this case:**

- Does hiring a sales representative in Spain create a permanent establishment or taxable nexus before we have an entity?
- If hiring begins while the PE question is unresolved, what is our exposure window?
- How does Spain tax our RSUs (restricted stock units) and options, and do employees need advice from local tax counsel at grant and vesting?
- Should we form a subsidiary, what intercompany services agreement does it need with the US parent?

**One of the questions for HR.** Will this person's day-to-day manager be local, or remote from headquarters? The skill includes it because the answer affects the employee-representation analysis and the employment agreement terms in some jurisdictions.